`user.message` is the event type that carries a user's words into a Claude Managed Agents session. In Anthropic's PHP SDK, where the feature lives under `$client->beta`, the event goes to `sessions->events->send()`. The session ID comes first as a positional argument. The named `events` argument follows and holds an array of event objects. Each `user.message` has a `content` array of blocks, and a text block pairs `'type' => 'text'` with the string in `text`.

```php
$client->beta->sessions->events->send(
    $session->id,
    events: [
        [
            'type' => 'user.message',
            'content' => [['type' => 'text', 'text' => 'Review the auth module']],
        ],
    ],
);
```